**Why can't I remove a Claude Tag channel in one `terraform apply`?**

I was planning a single change that deletes the Slack channel's block. A colleague says it needs two rounds. Is that right?

**Answer:** Your colleague is right. The `anthropic_beta_claude_tag_slack_channel` resource has deletion protection, so removal takes two applies:

1. Set `deletion_protection = false` on the resource and, in most cases, `enabled = false` in `settings` to turn Claude off. Apply. With a restricted compliance configuration, leave `enabled` alone.
2. Delete the resource block and apply again. This apply destroys the resource and removes the channel from Claude Tag.

The second apply can't be undone, and it deletes the channel's settings, sessions, and memory. All of this runs through the Claude Tag API, which is in beta for Claude Enterprise organizations only.